The `channel-digest` command belongs to the partner-built Slack plugin in the GitHub repository anthropics/knowledge-work-plugins, where it is defined in the file `partner-built/slack/commands/channel-digest.md`. It produces a digest of recent activity across multiple Slack channels. Its front matter describes it this way:

```
---
description: Get a digest of recent activity across multiple Slack channels
---
```

The plugin itself integrates Slack with Claude Code and Cursor IDE so that agents can interact with a Slack workspace through natural language.